The Claude Cookbook zoom tool improves how accurately Claude reads fine image detail, and it pays for that accuracy in extra tokens. Every zoom call re-sends the conversation along with a magnified crop of the requested region. A question that takes several zoom calls therefore uses more tokens than the same question sent to the Claude API as one call without the tool.